Making an outside service available to a whole Claude Team or Enterprise organization is something an Owner does from that service's connector page when the connector hasn't been added yet. If the page includes an **Admin** menu, the Owner looks there for the option, which is named **Connect for your team** or **Make available to org members**. An Owner who also wants to use the connector personally then connects their own account through the **Connect to Claude** or **Add** button that the page displays.